The Company Header of the S&P Global Corp Dev (corporate development) tear sheet holds seven fields. It shows the company name in large bold type, the ticker and exchange (left out for private companies), the HQ location, and the founding date with employee count. Enterprise Value appears as market cap for a public company or the latest valuation for a private one. Ownership gives the type, such as public, PE-backed (private-equity-backed) or founder-led. A Strategic Relevance line completes it.